**Our desktop-automation agent runs Claude Fable 5.2 on Amazon Bedrock with `computer_20251124`, and it works. I assume the same tool definition will carry over to the Claude API?**

It won't. Amazon Bedrock is the single exception. With `claude-fable-5-2`, the earlier computer use tool `computer_20251124` returns a 400 on every other platform, the Claude API included, so a clean run on Bedrock says nothing about how the request behaves elsewhere.

The replacement to use with Claude Fable 5.2 is `computer_toolset_20260801`. Switch your tool definition to it before you point the agent at the Claude API. The rejection of the older tool is one of four breaking changes that Claude Fable 5.2 has relative to Claude Fable 5.1.